Cache diagnostics, which identifies where a prompt prefix diverged between consecutive requests, is available on every Claude model through the Messages API. The applicable endpoint is `/v1/messages` with the `diagnostics` object. Two platforms support it: the Claude API and Claude Models on Google Cloud (Anthropic managed). Managed Agents does not offer the feature.